# Worked example: silence filling in the Zoom plugin's RTMS audio recorder

The RTMS skill of the partner-built Zoom plugin includes an `@zoom/rtms` example that records audio and pads interruptions with silence so that the file plays back continuously. It first requests audio in a fixed format:

```javascript
client.setAudioParams({
  codec: 1,          // L16 (PCM)
  sampleRate: 1,     // 16kHz
  channel: 1,        // Mono
  dataOpt: 1,        // Mixed stream
  duration: 20       // 20ms chunks
});
```

Three constants describe that format, and a helper function produces silence from them:

```javascript
const SAMPLE_RATE = 16000;
const BYTES_PER_SAMPLE = 2; // 16-bit
const MS_PER_FRAME = 20;

function generateSilentFrame(durationMs) {
  const samples = SAMPLE_RATE * durationMs / 1000;
  return Buffer.alloc(samples * BYTES_PER_SAMPLE);
}
```

For one 20 ms frame, the helper computes 16000 × 20 / 1000 = 320 samples and allocates 640 bytes.

The gap is the current timestamp in `client.onAudioData` minus the previous one. Two cases show the rule.

**A gap of 1,210 ms.** This meets the 500 ms threshold, so the recorder computes `Math.floor(gap / MS_PER_FRAME)`, which is 60. It writes 60 silent frames, 38,400 bytes in total, and only then writes the buffer that just arrived.

**A gap of 300 ms.** This falls below 500 ms, so no silence is inserted and the new buffer is written directly.

All writes go to one stream whose name comes from the webhook payload's stream identifier, and the stream is closed in the leave callback:

```javascript
const streamId = payload.rtms_stream_id;
const audioStream = fs.createWriteStream(`recordings/${streamId}.pcm`);

client.onLeave(() => {
  audioStream.end();
});
```